**The deprecated `id` field in the Delete Spend Limit response**

`id` is a string field in the response of the Claude API's beta Delete Spend Limit endpoint, `DELETE /v1/organizations/spend_limits/{spend_limit_id}`. The field is deprecated, and `spend_limit_id` should be used instead. Switching loses no information, because `id` always has the same value as `spend_limit_id`, which is the ID of the deleted spend limit. Both fields appear in the HTTP 200 response next to `type`.